A podcast host is done talking through ideas for her show's emblem. She wants the completed artwork as an actual file, along with a way to get to it.

The Logo Generator plugin for Claude has a component for that moment, named brand-mark-drawing-megascenes. Its description reads: "Use when the person wants a finished vector brand mark: create the finished file with MegaScenes and give them its file link." The condition is that the person wants a finished vector brand mark, which in this plugin means a symbol and wordmark drawn from a brand name and palette. The instruction to Claude has two steps: create the finished file with MegaScenes, then give the person the link to that file.

With the plugin added to Claude, the host would ask for the finished mark, giving her show's name and colours. The component directs Claude to answer with the file link.